**Surely I can't put the Google OAuth client secret in the Admin Console? It's a secret, so I figured it had to go somewhere else.**

The Admin Console can set it. In Claude Desktop on 3P, `inferenceVertexOAuthClientSecret` ("Google OAuth client secret", a string, available since 1.2581.0) holds the secret of the Desktop-app OAuth client whose ID you placed in `inferenceVertexOAuthClientId`, the Vertex key that enables Sign in with Google. Google does not treat the secrets of such clients as confidential, which is why Admin Console delivery is allowed for this key. You can also set it in an MDM profile or the local configuration file, or return it from a bootstrap server.